Whether a plugin change needs a manual reload in Claude Code depends on where it was made. If you made it in the `/plugin` panel, leaving the panel with those changes pending is enough, because Claude Code performs the reload for you. If it came from somewhere else, such as a `claude plugin` subcommand issued from a second terminal, the running session needs you to apply it by entering `/reload-plugins`.